# Two analysts discuss a subsidiary that went quiet

Priya and Tom maintain a daily job that compares stored attestation activities with the Compliance API's Security posture endpoint. The job keeps placeholders, records that stand in for what the stored activities or the response lack.

**Tom:** This organization used to return a 200. Today it returned a 404, so its attestation didn't show. Does that count toward closing its row 10 placeholder, the one for an attestation we have no activity for?

**Priya:** No. That placeholder resolves after two runs in a row don't show the attestation, but a 404 means the organization wasn't read. An unread run, like a run showing `not_evaluated`, neither counts toward the two nor restarts them. If the attestation shows again after resolving, we reopen the same placeholder.

**Tom:** And if the 404s continue?

**Priya:** Several runs in a row after an earlier 200 need a person, once. Start with someone who has access to the Security posture page and ask whether the page was turned off for that organization. If it wasn't, we contact our Anthropic representative.

**Tom:** What else could explain it?

**Priya:** The organization might have been deleted. Or our access, Security posture, or the endpoint might have ended for it.

**Tom:** Do we hold the open items until we learn which?

**Priya:** The cause doesn't change the cleanup. We resolve the organization's placeholders and unresolved mismatches with no review.

**Tom:** Then I'll remove it from the call list.

**Priya:** Leave it on. We keep calling it, and if a 200 comes back, we reopen what we resolved.